**The "chat trap" in Claude rollouts**

*Our staff have Claude, but they just type one-liners into it and never hook up their tools. Is that a known problem?*

It is, and it's called the chat trap: users default to short prompts with no connectors. Connectors are what give Claude access to the tools your teams use, such as Google Drive, Slack, Salesforce or GitHub.

Two moves address it. Your enablement must demo delegation side-by-side with chat, for instance the same task done as a short prompt without connectors and then as a delegated task with them. You should also push users to authenticate their connectors when they get provisioned, since Claude can't reach their tools and data until they do.